Believing that each reply must contain a picture, a developer automating a desktop photo organizer captures the screen after every click and keystroke Claude requests. With `computer_toolset_20260801`, the computer use toolset on the Claude API, just two member tools (individual actions) need an image in their result: `screenshot` and `zoom`. The `content` of such a `tool_result` looks like this:

```json
[
  {
    "type": "image",
    "source": {
      "type": "base64",
      "media_type": "image/png",
      "data": "iVBORw0KGgo..."
    }
  }
]
```

For other members, such as `left_click` and `type`, a brief text acknowledgment is enough:

```json
[{ "type": "text", "text": "OK" }]
```

The `cursor_position` member also answers in text, but its text holds the coordinates. The organizer's executor can branch on the member `name` and encode a PNG for the two actions that require one.